**We run one stream parser for every tool on the Claude Messages API. Some tools now set `eager_input_streaming: true` and others don't. Does the parser need two branches?**

One branch covers both. Fine-grained tool streaming, which the per-tool `eager_input_streaming` field turns on, follows the same accumulation contract as standard tool-use streaming: collect the `partial_json` strings from the `input_json_delta` events, join them, and parse the result when the content block stops.

What differs is how far you can trust the joined string. In standard mode the API buffers and validates each parameter value before streaming it. With fine-grained streaming the server forwards fragments without validating them, so the accumulated text might not be valid JSON. Your shared parser therefore needs error handling around the parse step.